**Q: After years in data warehouses, I assume "Field Naming Gotchas" in Anthropic's analytics skill template is only about column names. Correct?**

No, it reaches beyond columns. In the warehouse skill template from Anthropic's June 3, 2026 article on self-service analytics with Claude, that section collects hard-won one-line rules. One placeholder says which version of a field to use. Another picks between two similarly named tables that report one metric at different grains (levels of detail). A third settles which of two plausible sources is canonical for the headline metric. About a dozen more follow:

```
- Use `[field_x_v2]` NOT `[field_x]`
- [Two similarly-named tables report the same metric at different grains — which to use]
- [Which of two plausible sources is canonical for the headline metric]
- [… a dozen more hard-won one-liners …]
```